# Troubleshooting: earlier output can't be reviewed after attaching to a background session

**Applies to:** Claude Code with screen reader mode on, the opt-in mode that prints plain, linear text for screen readers such as NVDA and VoiceOver.

**Symptom.** You ran `claude attach`, or attached to a background session from agent view. Your screen reader's review commands and your terminal's search no longer reach earlier text through scrollback.

**Cause.** In screen reader mode, Claude Code normally prints scrolling text and leaves it in the terminal's scrollback. Attached background sessions are the exception. Attaching puts you in the terminal's alternate screen, which has no native scrollback. Other attached sessions behave the same way, and this behavior is a known limitation that hasn't been adapted for screen reader mode.

**Getting out.** The key depends on what has focus:

- On an empty prompt, press Left Arrow.
- When a dialog has focus, press Ctrl+Z.

**If something else is wrong.** When Claude Code doesn't work with your screen reader, magnifier, or terminal, open an issue on the Claude Code issue tracker at https://github.com/anthropics/claude-code/issues. Name your assistive technology in the title. In the body, list these details:

1. Your operating system
2. Your terminal application
3. The name of your assistive technology
4. The version of that assistive technology

A title such as "NVDA: problem after leaving an attached background session" meets the first requirement, and the four items above complete the report.